A technical lead at an agency is sorting the backlog and wondering which tickets could be handed to an agent that retries the same instructions many times. One ticket is a brand-new internal tool with a written test suite that defines success.

The help command of the Ralph Loop plugin, in Anthropic's claude-plugins-official repository, lists the work that Ralph is good for: well-defined tasks with clear success criteria, tasks requiring iteration and refinement, iterative development with self-correction, and greenfield projects. Ralph Loop feeds Claude the same prompt repeatedly in a Claude Code session, and each round sees the previous work in the files. The new tool fits two items on the list, since it is a greenfield project, built from scratch, and its tests give it clear success criteria.